# How to pull one day of plugin usage for an organization

These steps retrieve per-plugin install and invocation counts from the Claude API for a single day, across Claude Code, Cowork, and Chat and Cowork unified (Cowork's features inside claude.ai chat).

1. **Use a key with the right scope.** The Get Plugin Usage endpoint requires an API key that has `read:analytics`.

2. **Pick the day.** Pass it as `date`, a UTC date written YYYY-MM-DD. The earliest accepted value is 2026-01-01.

3. **Send the first request.** `limit` sets the number of results per page, from 1 to 1000. Leaving it out gives 100.

   ```http
   GET /v1/organizations/analytics/plugins?date=2026-03-10&limit=500
   ```

   Rows come back sorted by plugin name.

4. **Follow the cursor.** The response's `next_page` field supplies an opaque cursor. Copy it unchanged into the `page` parameter of the next request, in place of `{next_page}` below.

   ```http
   GET /v1/organizations/analytics/plugins?date=2026-03-10&limit=500&page={next_page}
   ```

5. **Handle dates that are too recent.** Data usually becomes available after a 1-day lag, though the lag differs from query to query. When the requested day is not ready, the error names the latest day that is available, so a scheduled job can read that day from the error and retry with it.

6. **Plan for revisions.** Figures for a day may move by a few percent over the days that follow. A job that stores daily results can fetch recent days again to pick up those changes.